**Names in a conversation, linked to profiles**

Jonah reports on local charities for a regional newspaper. When a chat with Claude brings up five or six nonprofits, he opens a browser tab for each and hunts for an official record by hand.

The Candid connector removes much of that step. It automatically identifies organization names mentioned in a Claude conversation and links them to their official Candid profiles. If Jonah asks about trends in climate philanthropy, for example, Claude links the organizations that come up while it synthesizes the findings. He can then continue with "Tell me more about" followed by an organization's name.

The connector is in beta and available on all paid Claude plans, and Jonah enables it under Settings > Connectors. Coverage is strongest for US-registered nonprofits.